**Exporting only events and logs, or only metrics, from Claude Code**

A team that wants Claude Code events and logs but no metrics enables telemetry, picks the `grpc` protocol, points at the collector and sets a single exporter, `OTEL_LOGS_EXPORTER`:

```bash
export CLAUDE_CODE_ENABLE_TELEMETRY=1
export OTEL_LOGS_EXPORTER=otlp
export OTEL_EXPORTER_OTLP_PROTOCOL=grpc
export OTEL_EXPORTER_OTLP_ENDPOINT=http://localhost:4317
```

For the opposite result, metrics with no events or logs, the other three lines stay the same and the exporter becomes `OTEL_METRICS_EXPORTER=otlp`. If an administrator has set an OTLP (OpenTelemetry protocol) endpoint in the Enterprise Admin Console, terminal sessions that export there keep using the console's collector.